`chat:sendNow` is the Claude Code action that sends queued messages right away instead of letting them wait while Claude works. It has two key bindings, `Ctrl+Enter` and `Ctrl+X Ctrl+S`. The first depends on the terminal: one that doesn't report extended keys passes `Ctrl+Enter` to Claude Code as plain `Enter`, so your draft gets queued and nothing is sent early. `Ctrl+X Ctrl+S` has no such dependency and works in any terminal. Sending queued messages with `Ctrl+Enter` requires Claude Code v2.1.275 or later.